Most of a Python subtitle-editing service talks to Claude through the Anthropic Python SDK, but one job launches a command-line HTTP tool in a subprocess. That job targets an endpoint with no typed method in the SDK, and it ignores the retry count that the rest of the service uses.

The client object can make that request itself. It has HTTP verb methods, including `client.get` and `client.post`, for undocumented endpoints, and options set on the client, such as retries, are respected on these calls.

```python
import httpx2
from anthropic import Anthropic

client = Anthropic(max_retries=5)

response = client.post(
    "/foo",
    cast_to=httpx2.Response,
    body={"my_param": True},
)
print(response.json())
```

The path `/foo` and its body stand in for the real ones. Because `max_retries=5` is configured on the client, it applies to this `client.post` call as well as to typed calls like `client.messages.create()`.